Testing a Claude API streaming client thoroughly means covering three scenarios. One is a link that dies while text is arriving: the API's error event never reaches the client, and the SDK branch for connection errors might miss the failure. Another is an error that the API reports after streaming has begun, which is the error event. The remaining one is a failure before the stream starts, which produces the usual errors by code, status or connection failure.